**Q: If some secrets slip past redaction in Claude Code permission requests, who gets to see them? And can my channel server trust that text?**

Credential masking, which Claude Code v2.1.234 or later applies to a permission request's `description` and `input_preview` fields, doesn't change who receives them. Whatever stays unmasked, such as a private-key block, goes only to servers you opted in with `--channels` or the development flag. As for trust, a channel server should treat both fields as untrusted unless you control the client fleet. Versions differ: clients before v2.1.211, for example, relay `description` raw.

A channel is an MCP server that bridges outside systems and a Claude Code session. Channels are in research preview, and Team and Enterprise organizations must explicitly enable them.